A consultant preparing a retail sector comparison notices that the tooling she installed refers to a sample workbook. She worries that every sheet Claude produces will be a clone of it.

The comps-analysis skill in Anthropic's anthropics/financial-services repository, which builds comparable company analyses, points to an example at `examples/comps_example.xlsx` and limits how Claude should use it and other example files. Examples are for understanding structural hierarchy (how the parts of the sheet flow), for grasping the expected rigor in statistical depth and documentation standards, and for learning principles such as clear headers, transparent formulas and audit trails. Claude is told not to reproduce their format or metrics exactly, not to copy their layout without considering context, and not to apply the same visual style regardless of audience. Her retail sheet should share the example's discipline without being a copy of it.